**Claude Science, Claude Academy and Apple Watch booleans**

`claude_science_auto_mode_enabled` reports whether members can use auto mode in the standalone Claude Science desktop app. In auto mode, Claude approves its own actions. `claude_academy_inference_enabled`, the admin setting "Claude in Academy", reports whether members can use Claude in Claude Academy. `claude_for_apple_watch_enabled`, labeled "Claude for Apple Watch", reports whether members can use Claude for Apple Watch. These three booleans belong to the Claude Compliance API's effective organization settings, returned by GET `/v1/compliance/organizations/{organization_id}/settings`.